**Q: We're planning to build on Claude Managed Agents. I take it Enterprise Frontier Safeguards would monitor those agent sessions too?**

No. As of Anthropic's announcement at AWS re:Invent, Enterprise Frontier Safeguards (EFS) did not cover Claude Managed Agents sessions.

EFS is an offering for detecting misuse of AI, in which automated safety monitoring analyzes data stored directly on infrastructure controlled by the customer. At the time of the announcement it was in public beta for eligible customers. Anthropic also said that EFS will be available in AWS AI Factories, through which Claude models run in a customer's own data center.